**A time window with no width**

An incremental sync job at a game studio lists local sessions (those run on users' machines) from Claude Platform's Compliance API, between its last checkpoint and a cutoff. When both times match, `GET /v1/compliance/apps/sessions/local` returns HTTP 400 `invalid_request_error`:

```text
created_at.lt must be strictly after created_at.gte.
```

This endpoint compares the lower bound (`created_at.gte` or `created_at.gt`) with the upper bound (`created_at.lt` or `created_at.lte`) when both are supplied. It rejects the request if the upper bound is not after the lower one, and the message names both parameters.

Equal bounds pass in only one pairing: `created_at.gte` with `created_at.lte`. The job used `created_at.lt`, so equal values failed. The developer can send an upper bound later than the lower bound, or drop one of the two bounds.